**Briefing: the new Claude Projects reaches Team and Enterprise in beta**

Anthropic's Claude changelog carried an entry dated November 30, 2026, titled "Projects is now in beta on Team and Enterprise." It announced that the new Projects, a feature in which Claude runs related work as parallel threads, had entered beta on those two plans.

*What the feature does.* A user sends Claude related work in one conversation. Claude divides that work into threads, which are the separate strands of the work, and runs them in parallel. It also tells the user what needs their input. The splitting is done by Claude, so the user's starting point is a single conversation that holds the related requests.

*How instructions work.* Instructions belong to the project as a whole. They are set once, and every thread in the project starts with them. A project that Claude splits into three threads therefore has three threads that each begin from the same instructions.

*Where it runs.* For eligible organizations, the beta works on web, desktop, and mobile. The changelog entry also addresses organizations that already have projects, stating that "your existing projects stay." Eligibility and setup are covered in the admin Help Center article.

*Status.* The November 30, 2026 release is labeled Beta, and the plans it names are Team and Enterprise.